Atomic coordinates and written notes have little in common, even when both describe human hemoglobin. A 3-minute exercise pairs them: an X-ray crystallography structure from the Protein Data Bank, and UniProt's curated record of variants in the beta chain. Both open files get attached to one chat with Claude. The exercise is lesson 34 of Claude Academy's AI Fluency for Scientists (beta), titled "Push the data capabilities: bring your data together".